**Briefing: Anthropic's guide to building skills for Claude**

*What it is.* "A complete guide to building skills for Claude" is a downloadable guide that Anthropic published on January 29, 2026. Its subject is how to build, test and distribute skills, and it addresses both standalone workflows and MCP-enhanced integrations.

*What a skill does.* A skill is a way to teach Claude a workflow one time so that Claude applies it consistently afterward.

*Why Anthropic wrote it.* By Anthropic's account, the people interested in skills had one request in common: more detailed guidance on making skills that are effective. They wanted that guidance to span the whole process, starting with planning and structure and continuing through testing and distribution. Anthropic put the guide together to fill that gap.

*What readers learn.* The guide lists these lessons:

- the technical requirements for a skill, and best practices for how to structure one
- patterns for standalone skills and for MCP-enhanced workflows
- patterns that have worked across different use cases
- how to test a skill, iterate on it and distribute it

Common troubleshooting patterns are covered as well. These topics match the request that prompted the guide: the material on requirements and structure serves the early stages of building a skill, while the material on testing, iteration, troubleshooting and distribution serves the later ones.